A tutoring company runs a math helper on Claude Managed Agents. Every Monday a student returns, and the helper asks again which grade she is in and repeats an explanation style that confused her last week. The team has been pasting old notes into each opening message by hand.

The symptom comes from a default: each Managed Agents session begins with a fresh context, and whatever state the agent built up disappears once the session ends. Memory stores, a beta feature, address this. A memory store is a collection of text documents that outlives any one session, so the agent can carry forward user preferences, project conventions, prior mistakes, and domain context.

The tutoring team creates a store, attaches it when creating each session, and lets the agent record what worked for the student. Next week's session, given the same store, can read those notes.